# Troubleshooting with Claude Code's built-in checks

Claude Code has a shell command, `claude doctor`, and an in-session command, `/doctor prompt-audit`. Both gained checks in December 2026, and the product also added a model retirement warning.

**Symptom: Claude in Chrome won't work at your company.**
Run `claude doctor`. Version 2.1.353 (December 18, 2026) added a Claude in Chrome section that shows when your organization's policy disables the feature. It names the policy key, which gives you something exact to take to an admin.

**Symptom: your sandbox settings seem to have no effect on macOS or Linux.**
Run `claude doctor` here too. Since 2.1.353 it has warned on those two systems about Windows-style sandbox paths in your own settings, and about a managed `sandbox.enabled: false` that switches off your own sandbox setting.

**Symptom: you suspect an instruction is hurting the writing.**
Run `/doctor prompt-audit`. Version 2.1.354 (December 21, 2026) improved it to check saved memories and to find writing-style rules that make Claude's writing worse. A rule such as "sacrifice grammar" is the kind it looks for.

**Symptom: a retirement warning mentions Claude Opus 4.1.**
Version 2.1.353 added these warnings. It gave the retirement date on Bedrock as January 8, 2027, and reported that the model was retired on Vertex on September 14, 2026. Use `/model` to switch to another model.